**The budget in an eval hill-climb**

The budget agreed for a `/claude-api hillclimb` run on a Claude-powered app acts as a guide, not a wall. As the loop of change, rerun and review approaches it, two situations justify telling the user and offering an extension instead of stopping cold: the eval score is still climbing, or an obvious idea has not been tried. Stopping is appropriate when no metric has obvious room left. The alternative is to report the best result so far and ask.